Unspent credits from a Claude Max, Ultra, or Team plan won't hold off an automatic refill of purchased credits. The Claude Console feature behind that refill, auto-reload, compares its threshold with the purchased balance only and ignores the included API credits. An organization can therefore be reloaded while part of its monthly plan credit is still available.